The `urls` field in an `agent_identity.wag.authorization_servers` entry holds the URL prefixes of the MCP servers that one OAuth authorization server protects, on self-hosted Claude Managed Agents. Matching works on whole path segments, and the scheme, host, and port must be the same as the prefix's. A prefix that has no path covers every path. The field is required and has no default. The same is true of its companion, `issuer`, which must be exactly the issuer URL that appears in the authorization server's metadata.